**What fields does an `mcp_servers` entry need?**

In Claude Managed Agents (beta), each item in an agent's `mcp_servers` array describes one connection to a Model Context Protocol (MCP) server. All three fields are required:

| Field | Rule |
| --- | --- |
| `type` | Must be `"url"` |
| `name` | 1–255 characters, unique within the agent |
| `url` | The remote MCP server's endpoint, at most 2,048 characters |

```json
{
  "type": "url",
  "name": "github",
  "url": "https://api.githubcopilot.com/mcp/"
}
```

No authentication token belongs in this object; credentials come from a vault when the session is created. The server also needs an `mcp_toolset` entry in `tools` that refers to it by name. On Amazon Bedrock, AgentCore Gateways replace server URLs.